**Timeline: dated developments in the claude-for-legal currency watch**

The product-legal plugin in Anthropic's claude-for-legal repository keeps a list of fast-moving legal areas in `references/currency-watch.md`, last verified on 2026-05-10. Its dated entries, put in order, read as follows.

- **2021.** AMG Capital established that §13(b) does not authorize monetary relief. The Federal Trade Commission (FTC) has to use §19 or administrative process, which the file says changes the settlement calculus.
- **2023.** The endorsement guides were updated. They concern influencer disclosure, fake reviews and testimonials.
- **December 2025.** X was fined €120M, the earliest example the file gives of ramping enforcement of the EU's Digital Services Act (DSA).
- **March 2026.** A formal DSA investigation of Snapchat is recorded for this month. So is FTC v. Humor Rainbow/OkCupid, which treated undisclosed training-data sharing as a §5 violation.
- **April 2026.** Preliminary DSA findings concerned TikTok and adult platforms. The file warns that DSA obligations are actively enforced where a product serves EU users.
- **April 22, 2026.** This was the compliance deadline for the 2025 amendments under COPPA, the Children's Online Privacy Protection Act. Biometric identifiers and government IDs became "personal information", separate consent is needed for third-party disclosure tied to targeted advertising, an information security program is mandatory, and indefinite retention is prohibited.
- **December 2, 2026.** The file gives this as the deadline for the EU AI Act transparency obligations, on a timeline shortened by the Digital Omnibus, which set the grace period to 3 months. The date was still ahead when the file was verified.

One related item has no date. The FTC's "click to cancel" rule, listed under dark patterns and negative options, is marked as needing its current status verified.